**Q: What operations does the project tags Admin API support?**

Anthropic lists three for Claude Enterprise organizations. The API can list tag keys, which are reporting categories such as cost code that an organization owner creates in claude.ai. It can add values to a tag key, for example the value CC-4410 under a key named cost_code. And it can set tags on a claude.ai project. After projects are tagged, the organization's Claude Enterprise usage and cost reports group by those tags. The Admin API for project tags was announced on Dec 10, 2026 and is in beta for eligible Claude Enterprise organizations.